**Q: I'm mocking HTTP routes for my Go tests. My stub for streaming a Bedrock thread's events ends in `/events/stream`, like the session one, and it never gets hit. What path does the SDK use?**

The thread path ends in `/stream` with no `/events` segment. In the Anthropic Go SDK, the beta method `client.Beta.Bedrock.Sessions.Threads.Events.StreamEvents` sends GET /v1/sessions/{session_id}/threads/{thread_id}/stream. The session-level method is the one that uses GET /v1/sessions/{session_id}/events/stream, so the two routes need different stubs.

The thread method takes a context, the thread ID and params. It returns a single value, `*ssestream.Stream[anthropic.BetaManagedAgentsStreamBedrockSessionThreadEventsUnion]`, with no `error` beside it.

```go
// params is an anthropic.BetaBedrockSessionThreadEventStreamParams
stream := client.Beta.Bedrock.Sessions.Threads.Events.StreamEvents(ctx, threadID, params)
```